**`{"type": "block"}` on a read-only Claude Tag entry**

`{"type": "block"}` in the `action` field normally identifies a block entry, a Bundle rule that refuses matching requests. When the same entry also has `read_only` set to `true`, it might instead be an entry that requires approval. The Claude Tag API presents such an entry as a block entry, and the entry refuses requests the way one does. Nothing in the response separates the two cases, since no field marks the approval requirement. The API is in beta and serves Claude Enterprise organizations only.